"How much new syntax do I have to learn?" asks a developer at a school science magazine. He has written single Claude calls in Java for months and now needs background briefs on dozens of topics, produced in one unattended run.

Very little, as far as each request's settings go. With the Message Batches API, the Java SDK describes each request through `BatchCreateParams.Request.Params.builder()`, which has the same methods he knows from the `MessageCreateParams` builder: `.model()`, `.maxTokens()`, `.addUserMessage()` and `.addTool()`.

```java
BatchCreateParams.Request.Params.builder()
    .model("claude-opus-5-6")
    .maxTokens(16000L)
    .addUserMessage("Summarize climate change impacts")
    .build()
```

The methods match, but the types are not interchangeable, so only the batch type goes into `.params(...)`. A builder method is also no promise of support: batch requests can't set `stream`, `speed`, `fallbacks` or `max_tokens: 0`.